To keep costs bounded while a client automatically restarts turns in self-hosted Claude Managed Agents, give the session a spending limit. The risk arises with `tool_use_limit_reached_error`: the turn ends, the client replies with a `user.message`, and the session carries on. Repeated without a limit, that cycle puts no ceiling on what the session spends. The control to set is a session budget, whose amount is in cents.